# Commands and Skills Compared in Anthropic's Customer Support Plugin

Anthropic's Customer Support plugin, described in its README as turning Claude into "a customer support co-pilot," contains five slash commands and five skills. A slash command names a task to be done, and a user types it with a leading slash. Each skill covers a body of method, such as frameworks, formats and guidelines for one area of support work.

The commands are `/triage`, `/research`, `/draft-response`, `/escalate` and `/kb-article`. The skills are `ticket-triage`, `customer-research`, `response-drafting`, `escalation` and `knowledge-management`. By subject, the two lists line up one to one:

| Command | Skill on the same subject | What the skill covers |
|---|---|---|
| `/triage` | `ticket-triage` | Category taxonomy, priority framework (P1-P4), routing rules, duplicate detection |
| `/research` | `customer-research` | Multi-source research methodology, source prioritization, answer synthesis |
| `/draft-response` | `response-drafting` | Communication best practices, tone guidelines, templates for common scenarios |
| `/escalate` | `escalation` | Escalation tiers, structured escalation format, impact assessment, follow-up cadence |
| `/kb-article` | `knowledge-management` | Article structure standards, writing for searchability, review cadence, maintenance |

The names differ slightly between columns, so they are easy to confuse. The command for writing a reply is `/draft-response`, while the skill is `response-drafting`. Knowledge base articles come from `/kb-article`, and the related skill is called `knowledge-management`.

Two skills mention a cadence, in different senses. For `escalation` it is a follow-up cadence, and for `knowledge-management` it is a review cadence. The P1-P4 priority framework and duplicate detection belong to `ticket-triage`.